Five levels deep is how the Zoom plugin's Video SDK guide for Windows, kept in Anthropic's knowledge-work-plugins repository, measures the SDK's object hierarchy. Every path through those levels needs a starting point, which is the root object of type `IZoomVideoSDK*`. An application obtains that pointer at Level 0 from a global factory function, and the function is called `CreateZoomVideoSDKObj()`. Session methods and helper getters then hang from the returned root at Level 1.